**Q: Claude Tag API gives me a 404 on a Slack workspace that definitely exists. Shouldn't that be a 403 if it's a permissions thing?**

The Claude Tag API (beta, for Claude Enterprise organizations) doesn't separate the two cases. A channel or workspace that your organization doesn't own returns the same `404` as one that doesn't exist, so the status alone can't tell you which situation you're in.

Ownership comes from a connection. An organization owner connects the Slack workspace to your organization in claude.ai, and for as long as that connection is active, your organization owns the workspace and the channels in it. A useful first check is to ask an owner whether that connection was made and is still active.